**My agent saved fine with its advisor last month, so the model pairing is settled for good, correct? (Claude Managed Agents)**

No. Saving is the first of three checks in Managed Agents (beta). The pairing between the agent's model and its advisor, the model it consults for guidance, is validated on save, again at session creation, and again as each consultation starts. The first two reject an invalid pairing with a 400 validation error. The third is gentler: that consultation fails and the session continues.

To be valid, the advisor must meet a minimum capability level and be at least as capable as the agent's model, so equal capability is fine. The advisor tool's model compatibility table lists the valid pairs. Amazon Bedrock doesn't offer advisor models.